An advisor who works mostly with retirees has a client who must still take a mandatory withdrawal from his IRA this year. The same household is overweight in stocks, and a sale inside the IRA looks like a natural fix. She wants the two matters handled together.

The portfolio-rebalance-review skill in Anthropic's Claude for Financial Advisors plugin addresses this in Step 4, Rebalance Prep. It tells Claude to check required minimum distribution (RMD) status before an IRA sell appears in the plan, so that the plan doesn't create a distribution shortfall. When a sale is needed, the skill prefers using an already-required RMD as the funding source over an unrelated one. The result is a draft plan for the advisor to weigh, since the skill never stages, places or executes an order.